A Slack bot that queries GitHub, or a daily digest that pulls tasks from Linear, can come from nothing more than a plain-English description of the workflow. Such automations are built with Agent 4 from Replit, which Anthropic's case study credits with creating a meta-agent that constructs other AI agents. The same case study shows Replit's users extending beyond traditional developers, with sales operations teams making CRM integrations and marketing teams making custom analytics dashboards.